**A new teammate's starting permission mode**

Permission modes can't be set per teammate at spawn time in a Claude Code agent team. A new teammate begins in the mode of the lead, the main session that spawns it. That inheritance includes `bypassPermissions` mode, which the `--dangerously-skip-permissions` flag turns on. A lead in `dontAsk` mode is the exception, and its teammates start in Manual mode; for a split-pane teammate of a Manual or `dontAsk` lead, that needs Claude Code v2.1.317 or later. Agent teams are experimental and are enabled with `CLAUDE_CODE_EXPERIMENTAL_AGENT_TEAMS=1`.